**The `billing:attribution` scope on a repeat approval (Linked billing beta, Claude Platform)**

`billing:attribution`, held alone by a Linked billing connection, can be approved again without replacing that connection. A connection joins a customer's Claude organization to one of your user profiles. When the customer approves this same single scope once more, the code exchange gives back the connection ID you already have, together with a new access token. Your only follow-up is to save that token. The result differs if `offline_access` is part of either the old or the new scopes.